**Q: One of my existing smart reports delegates in Claude Enterprise now has a "Not on Custom roles" badge on their row. They were fine when I added them. What happened?**

Their access level was changed at some point after you added them. Smart reports delegates, the non-admins who run reports for assigned groups, departments, or cost centers, have to be on the **Custom roles** access level. When the **Not on Custom roles** badge appears on the row of someone already listed on the **Manage access** screen, it signals that they have since been moved off that level. To resolve it, open **Organization settings > Members** (claude.ai/admin-settings/members), where access level is set per member, and change theirs back to **Custom roles**.